Sam, a freelance web developer, connects Claude Code straight to Amazon Bedrock with no gateway or proxy in between. He uses auto mode, in which Claude Code asks Amazon Bedrock by default to check Claude's actions before they run, and he wants evidence that this is happening in his session.

For a direct connection, on Claude Code v2.1.319 or later, he can test the main conversation this way:

1. Send a prompt in auto mode on a supported model.
2. Wait until the reply arrives.
3. Run `/status`.
4. Find the **Auto mode server** row and look for `Enabled`.

The prompt and its reply come before `/status`. This test applies only to direct connections. A colleague who reaches Bedrock through a gateway or proxy follows a different procedure, titled "Debug auto mode checks" in the Claude Code docs.